**`/t` in a Claude Code prompt**

`/t` was introduced in Claude Code 1.0.115 on September 16, 2025. Typing it in a prompt temporarily disabled thinking mode.

```
/t
```

The effect was temporary, so it did not switch thinking mode off for good. That release also improved the thinking mode display with enhanced visual effects.